A law firm's operations lead is writing a one-page guide for staff on what they can have Claude enter besides case files, such as a new client, a phone call or a filing cost. She needs the exact list.

She takes it from the 8am MyCase plugin, which connects Claude to 8am's legal practice management software MyCase and lists its tools, the named actions available to Claude. Beyond the case tools, the creation tools include `create_call`, `create_client`, `create_client_note`, `create_company`, `create_company_note`, `create_custom_field`, `create_custom_field_options`, `create_document`, `create_document_version`, `create_event` and `create_expense`. Her guide adds two conditions. Claude adds and updates records on the Advanced MyCase plan, and every request runs under the signed-in person's existing MyCase permissions. Staff make the requests in plain language.